**Claude Tag Activity Feed events**

Claude Tag Activity Feed events are the events that a change to Claude Tag records. Claude Tag is Claude working as a teammate in Slack, where a mention in a channel gets an answer in the thread. For a Claude Enterprise organization that configures channels and workspaces with the beta Claude Tag API, these events are the record that its changes leave in the Activity Feed.